**Q: My Claude Code install on a Linux server just prints `Killed` and stops. No other explanation. What now?**

On Linux, the fix for `Killed` during a Claude Code install is to free memory or add swap space, which is disk space the system uses as extra memory.

Check the exact wording first, since a similar message is handled differently. `Installation was killed before it could finish` has no single remedy: the fix depends on the exit code, so note the code and address the cause it points to.

A third way the install can stop is `Raw mode is not supported`. For that message, rerun the installer.